**I'm new to Claude Managed Agents. My session went idle with `budget_reached`. Do I need to start a fresh session, or send some kind of resume command?**

Neither is needed. The `budget_reached` stop reason in Managed Agents (beta) means that the session's spend at public list rates reached its cap and the session paused without terminating. Send a session update that either changes the budget or removes it. Once the platform accepts that update, whatever the budget paused picks up automatically, and your client has nothing further to send.

If the session uses workflow runs, each run that the budget paused emits a `workflow_run.status_running` event. Runs that an interrupt paused are different: they stay paused and get no such event from the update.